**Output that looks wrong and matches no known error**

Not every oddity in a resumed Claude turn is a fault. Repeated text in a stream, for instance, can come from deltas marked `replayed: true`, which a display should skip if it already showed that output. Once the known causes are ruled out and the response still seems wrong, the next move is to report it to support. For requests that enable the Resumable Messages beta (header `resumption-2026-10-08`), that report should contain the request ID of the unexpected response.